**Exercise with solution: scoping an internal review tool on the Claude Compliance API**

**Task.** A Claude Enterprise security team lists five features for an internal tool. The team holds an Admin API key and already runs OpenTelemetry logging for Cowork. For each feature, say whether the Compliance API (`/v1/compliance/*`) fits and what it requires.

1. Show the transcript of a past Cowork session.
2. Open a non-text file and a project attachment from claude.ai.
3. Delete a chat on request.
4. List members, roles, and directory groups, with each organization's settings.
5. Refuse a prompt while the user waits.

**Solution**

1. It fits. Although OpenTelemetry logging can capture prompts and responses, Anthropic recommends the Compliance API for Cowork and Claude Code session content. Retained per-session transcripts come from Anthropic on request. Listing sessions and retrieving transcripts takes a Compliance Access Key, so the Admin API key is not enough.
2. It fits, again with a Compliance Access Key, which is required to read chat content, files, and project attachments. Full non-text files are an example of the richer data that the Compliance API returns compared with inference hooks.
3. It fits. Chats, files, and projects can be deleted on demand, and only with a Compliance Access Key.
4. It fits. The API lists linked organizations, members, roles, and directory groups, and reads every organization's effective settings. These endpoints need a Compliance Access Key carrying the relevant scope.
5. It doesn't fit. The Compliance API retrieves records after the fact. Acting inline, before inference, is the job of inference hooks.

**Result.** The team creates a Compliance Access Key with the scopes for features 1 through 4 and treats feature 5 as a separate inference hooks project.